**Schema version mismatches between MCP clients and servers**

When a Model Context Protocol (MCP) client assumed one JSON Schema version and a server assumed another, validation could fail. Some implementations had chosen draft-07 and others 2020-12, since the specification never said explicitly which version applied to embedded schemas. The same silence let SDK ecosystems drift apart and forced developers into arbitrary version choices. These problems motivated SEP-1613, created on 2025-10-06, which settled on JSON Schema 2020-12 as the dialect to assume by default.